# Aqua: an overview of the plugin

Aqua is a plugin in the Claude plugin marketplace. Its name is an acronym: AQUA stands for AI-powered Quality & Unified Application Engineering. The listing describes it as a staged workflow that carries a project to shipped features from one of two starting points, either a new idea or a codebase that already exists.

The work proceeds in a set sequence. It opens with either adaptation of existing code or research into a technology stack. Deployment setup and cold start come next, followed by the toolkit and the agents. The sequence ends in a feature loop, which the listing says is built on GitHub Spec Kit, Ponytail and security skills.

Six named items appear in the listing:

- `aqua`
- `aqua-adapt`
- `aqua-agents`
- `aqua-deploy`
- `aqua-discover`
- `aqua-feature`

Alongside these, the plugin includes a PreToolUse hook, which runs before a tool call.

The item called `aqua`, which shares its name with the plugin, has a different job from the other five. Each of those five is assigned to a numbered stage, while `aqua` serves as the entry point and router for the staged project workflow. It is meant for use when the user says "aqua" or wants to start a new project from an idea, and these are two of the cases it covers rather than the complete set.